**Q: Strange pattern: ordinary turns continue fine on one of my message threads, but sending an async call's delayed result gives a 404. Did I break something?**

Not necessarily. Some Messages API message threads (beta header `message-threads-2026-08-12`) don't accept late results at all, a late result being an async tool call's result sent in a later request. Nothing tells you this beforehand. The one signal is the 404 with the code `thread_not_found` on the continue request, the same error an expired thread returns, and it gives no reason. There is also no API to list or read a thread. Treat the error as an expected branch: replay the conversation from your own copy in a new create request that includes the result.